# Troubleshooting: pausing a Managed Agents deployment on Google Cloud

This entry covers points of confusion when pausing a Claude Managed Agents (beta) deployment on Google Cloud (Anthropic managed).

**You cannot tell where the project and workspace belong.** Both go in the URL path on `claude.googleapis.com`, ahead of `/invoke/`. The bearer token is the output of a `gcloud` command:

```bash
curl https://claude.googleapis.com/v1/projects/$ANTHROPIC_GOOGLE_CLOUD_PROJECT/locations/global/workspaces/$ANTHROPIC_GOOGLE_CLOUD_WORKSPACE_ID/invoke/v1/deployments/$DEPLOYMENT_ID/pause \
    -X POST \
    -H 'Content-Length: 0' \
    -H 'anthropic-version: 2026-10-21' \
    -H 'anthropic-beta: managed-agents-2026-04-01' \
    -H "Authorization: Bearer $(gcloud auth application-default print-access-token)"
```

**You are unsure which ID to supply.** The tail of that URL is the Pause Deployment route, `POST /v1/deployments/{deployment_id}/pause`. The string `deployment_id` is the unique identifier of the deployment being paused, such as `depl_011CZkZcDH3vPqd7xnEfwTai`. It matches the deployment object's `id`, which starts with `depl_`, and not the `agent_` ID nested under `agent`.

**You are looking for a field in the reply.** A sample deployment object from this endpoint identifies itself through `id`, `type` (the value `"deployment"`), `name`, `description` and `metadata`. Its configuration appears in `agent`, `environment_id`, `vault_ids`, `resources`, `initial_events`, `schedule`, `budget` and `async_tools`. State is reported in `status` and `paused_reason`, and the time fields are `created_at`, `updated_at` and `archived_at`.

**The budget looks far too high.** A `budget` of `{"type": "limit", "max_list_cost": {"amount": "2500", "currency": "USD"}}` is a limit of $25 rather than $2,500. The `amount` is a string expressed in cents.